**When exactly are stubbed tools justified in an eval of a Claude app, and what is left to grade?**

Two situations justify them:

- The tools have real-world side effects, such as sending emails, writing to databases or deleting files, so running them is unsafe.
- The tools depend on live external state that has since changed, so a run is not reproducible.

In either case, stub those tools, and optionally have the stubs replay canned tool results. The eval then grades the model's tool calls and its response text instead of the downstream effect. For an email tool, you check the call the model made, since nothing is sent. Outside these two cases, run the real entry point and measure real outcomes.